Recovery steps such as stripping thinking blocks or setting the beta `prefix_mismatch_behavior` option to `"drop_block"` let one broken Claude API conversation continue. Preventing the "bound to a different conversation" 400 error in conversations that have not started yet takes a different approach. Because the error is diagnosed by comparing `system`, `tools`, and earlier messages with what was sent when the thinking block was produced, the application should add turns without rewriting previous ones. In other words, it keeps the conversation history append-only.